A platform team at an online retailer keeps one shell helper that attaches the same headers to every cURL call to Anthropic. Their key covers the whole organization, so the helper always adds a workspace ID. Calls that generate product descriptions work. Then a developer reuses the helper for an internal tool that calls the Admin API, and those requests are turned away.

The shared header is the cause. `anthropic-workspace-id` carries a workspace ID of the form `wrkspc_...`, and the Claude API requires it when a key is scoped to the whole organization. Admin API requests are excluded from that rule and refuse the header, so it must be left off them even with an organization-wide key.

The fix is to make the header conditional. The helper keeps `-H "anthropic-workspace-id: wrkspc_..."` on calls such as those to `https://api.anthropic.com/v1/messages` and drops that line whenever the target is the Admin API.